**The "Can view" admin permission in Claude Enterprise**

"Can view" is the read-only level for an admin area on a Claude Enterprise custom role, set on the role's Permissions tab. A member with this level sees the same pages and settings as someone who can manage that area, but every control is disabled or shown as read-only. It suits compliance reviewers, finance auditors, security teams and anyone else who needs to see the configuration without changing it.